The operations director of an engineering firm would like Claude to look only in the SharePoint site for one project, so that results from other departments stay out of the way. She asks her administrator where to enter the list of allowed sites.

No such list exists. The Microsoft 365 connector for Claude searches SharePoint across the entire tenant, and restricting search to specific sites isn't supported. What limits the results is the permissions of the person asking: Claude finds only what that user is already allowed to see in Microsoft 365.

Three delegated permissions make file reading possible. Files.Read reads the user's files, Files.Read.All reads all files the user can access, and Sites.Read.All reads items in SharePoint sites. Together they cover OneDrive and SharePoint, so the director's searches span every site her own account can open.